**Since updating a Claude Tag Bundle Domain is a POST, I assume I have to resend the entire rule each time or lose my settings. Right?**

That assumption is wrong. The Claude API's beta Update Bundle Domain endpoint changes only what you send. Both body parameters, `action` and `match`, are optional, and an omitted field stays unchanged. This applies inside `match` too, so the body below changes the ports and leaves the rule's hosts, methods, path patterns, and action alone:

```json
{
  "match": {
    "ports": [443]
  }
}
```

There is one exception. If your request changes `action`, which is the allow or block decision of the network rule, it must also send `ports`, `methods`, and `path_patterns`.